**Architecture decision record: keep master copies outside the Claude Files API**

*Status:* accepted.

*Background.* Our product catalog PDFs are uploaded to the Files API once and then referenced by `file_id` in Messages requests. One proposal was to discard the local PDFs after upload and treat the Files API as the only copy.

*Decision.* We keep every original in our own storage and regard the uploaded file as a working copy.

*Reasons.*

1. Uploads cannot be read back. Downloading is limited to files that skills or the code execution tool created, identified by `"downloadable": true` in their metadata. Calling `GET /v1/files/{file_id}/content` on one of our catalogs returns a 400 error. (A 404 from that endpoint is the response for a file that has reached its `expires_at` expiration time.)
2. Stored files are fixed. No operation modifies or renames a file after upload. Correcting a price means uploading a corrected PDF and deleting the old one, and producing the corrected PDF requires the original.
3. Deletion is final. A deleted file cannot be recovered, so a cleanup mistake can be repaired only by uploading again from our copy.

*Consequences.*

- Each catalog must stay within 500 MB, the maximum for one file, and all files together count against 1 TB for the organization. A replacement and its predecessor are both stored until we delete the predecessor.
- We point new requests at the new `file_id` before running `client.files.delete(file_id)` (Python) on the old one. The old file becomes inaccessible through the API shortly after deletion, although it may persist in Messages API calls already active and in their associated tool uses.
- Anthropic's data retention policy governs how files that users delete are deleted.